An owner who exports a Claude organization's data on a Team or Enterprise plan will find one kind of content missing for now. Projects in which Claude starts a thread for each piece of work and runs the threads in parallel aren't yet covered by data exports. These belong to the new version of Claude projects, which is still in public beta.